A back-patch published later in time, or the deletion of a release, can leave a plugin's "latest" GitHub release no further ahead than the commit already pinned in the marketplace. Such a release is refused, because release-tracked pins only move forward. Those pins do keep advancing on their own whenever the developer cuts a newer release, unless the plugin is also listed in `freeze-shas`, the hard hold that wins when a name is in both lists. This describes the `releases-only` mode of `bump-plugin-shas` in anthropics/claude-plugins-community.